`probesdk-web` is an official Zoom repository, at github.com/zoom/probesdk-web, for testing device, network and server connection. The partner-built Zoom plugin in Anthropic's `knowledge-work-plugins` repository includes it in its curated list of Zoom repositories, `skills/general/references/community-repos.md`. There it is the only entry under Tooling & Utilities, in a table headed "Official Tools (by Zoom)".